A startup's operations engineer, Devin, has been asked to set up Claude so the founders can get help with offer letters and onboarding plans. He has a terminal open and needs the exact steps.

What he wants is the human-resources plugin, a people operations plugin kept in Anthropic's GitHub repository anthropics/knowledge-work-plugins. Installing it takes two commands, run in this order:

```bash
claude plugin marketplace add anthropics/knowledge-work-plugins
claude plugin install human-resources@knowledge-work-plugins
```

The first command adds the repository as a plugin marketplace. The second installs the plugin by naming it, `human-resources`, followed by `@knowledge-work-plugins`. The plugin includes slash commands that match the founders' request: `/draft-offer` drafts an offer letter with compensation details, start date and terms, and `/onboarding` generates an onboarding checklist and first-week plan for a new hire.